**Staying on the current configuration**

Customer-managed encryption keys, the HIPAA-ready configuration, and zero data retention for Claude Code have one consequence in common for a Claude Enterprise organization: using any of them keeps the organization on the setup it has today. The feature these organizations can't get yet is the unified Claude experience, the merger of Chat and Cowork controlled by the Chat and Cowork unified setting, which other Enterprise organizations can already turn on.